The Claude Console and the Admin API are the two ways to turn on Enterprise Frontier Safeguards (EFS) for an eligible existing workspace. The Default Workspace and Legacy zero data retention workspaces aren't eligible. Either way, one bucket serves both storage settings. In the Console, open the workspace's **Data retention** page, select **Enterprise Frontier Safeguards**, choose your bucket for both settings and your key if you use one, then save. Should the page ask about your end users, give the answer you'd give when creating an EFS workspace.